Dmitri is a cloud engineer at an agricultural equipment maker that uses Claude Platform on AWS. A coworker sent him a command for checking whether the Compliance API is on, but it points at `api.anthropic.com` with a bearer key, while Dmitri works with AWS credentials.

On Claude Platform on AWS, the beta Get Compliance Settings endpoint is called at a regional AWS host, and the request is signed with SigV4 through curl's `--aws-sigv4` option:

```bash
curl https://aws-external-anthropic.$AWS_REGION.api.aws/v1/organizations/compliance_settings \
    -H 'anthropic-version: 2026-10-21' \
    --aws-sigv4 "aws:amz:$AWS_REGION:aws-external-anthropic" \
    --user "$AWS_ACCESS_KEY_ID:$AWS_SECRET_ACCESS_KEY" \
    -H "x-amz-security-token: $AWS_SESSION_TOKEN" \
    -H "anthropic-workspace-id: $ANTHROPIC_AWS_WORKSPACE_ID"
```

The access key ID and secret go to `--user`, the session token goes in `x-amz-security-token`, and the workspace ID goes in `anthropic-workspace-id`. The `state` field of the response shows `"enabled"` or `"disabled"` in its `type`.